Treating a new session as confirmation that every Model Context Protocol (MCP) server is up and every vault credential is accepted would be a mistake in Claude Managed Agents (beta). Creation checks each declared server's host against the environment's networking, but it tests neither reachability nor credentials. To learn about those failures, an application watches the session's events. The one to look for names the failing server in `mcp_server_name` (`mcpServerName` in Java and PHP, `McpServerName` in C#, `MCPServerName` in Go), reports a `retry_status`, and is called `session.error`.